Marta plans conference trips for a small architecture firm. She spends much of her day in Claude Desktop drafting itineraries, and she wants to look up flights in the same place where she writes them instead of switching to a browser tab for each leg.

The Kiwi.com connector, listed in the Claude marketplace, addresses this. It brings flight search directly into Claude, and the listing sums it up as "Search flights in Claude." The connector works with both Claude and Claude Desktop, so the desktop app that Marta already uses is covered.

To get it, she opens the Kiwi.com listing at https://claude.com/marketplace/plugins/kiwi-com and selects "Add to Claude," a link that opens in a new tab.